Priya maintains a Model Context Protocol (MCP) server for a warehouse inventory system. She keeps wondering how the labels she attaches to her tools should help agents act safely, and she wants to find the people in the MCP community who think about that question full time.

The place for her is the MCP Tool Annotations Interest Group. Its initial charter is dated 2026-04-20, and its group type is Interest Group. The group's mission is to explore what role tool annotations, hints such as `readOnlyHint` attached to a tool, play in making agentic systems across the MCP ecosystem both safe and usable. It gathers use cases from server and client authors like Priya, evaluates existing and proposed annotations, and considers where the annotation model should go in the long term. Discussion happens in the Discord channel #tool-annotations-ig.